**Q: Configured Claude Code for Google Cloud (Anthropic managed), but it still asks me to log in. Is my old Vertex variable to blame?**

No. `CLAUDE_CODE_USE_VERTEX`, the switch for the Google managed service, can stay set. When Claude Code requests a login, or `/status` shows another provider or no `API provider` line, work through these checks for Claude Models on Google Cloud (Anthropic managed):

- `CLAUDE_CODE_USE_ANTHROPIC_GOOGLE_CLOUD` is `1`.
- `claude --version` prints 2.1.307 or later. Run `claude update` if it's older.
- `CLAUDE_CODE_USE_BEDROCK`, `CLAUDE_CODE_USE_FOUNDRY`, and `CLAUDE_CODE_USE_ANTHROPIC_AWS` aren't set. Remove them from both your shell and your settings files.

Restart Claude Code after you change any variable.